`STATES.md`, the state policy scrape checklist in the fraud-detection skill of `anthropics/healthcare`, notes that Alabama Medicaid issues its provider manual as quarterly per-chapter PDFs, with April 2026 as the edition recorded. The `.aspx` index page sits behind a CPT/CDT click-through. The chapter PDFs themselves are not blocked by it: curl fetches them directly and receives a 200 response.